**On-call lead here. If I have Claude Tag poll our alerts, will it spam the channel on every check? What does it need connected?**

It won't post on every check. The alert investigation routine in Claude Tag looks at the alerting dashboard on a schedule and posts only when something changed. For anything new, you get a first pass at diagnosis, so the investigation is already underway before anyone asks.

The prerequisite is a monitoring connection such as Datadog or PagerDuty. A routine uses the connections of its channel, so send this where that connection is available:

```text
@Claude every two hours, check the alerting dashboard against its last state. For anything new, post when it started, what changed around then, and what to look at first.
```

You can tighten the interval, but once an hour is the fastest schedule allowed.